A `stop_reason` of `"schema_enforcement_failed"` on a Claude API response means that the output never matched the schema the developer supplied. Two rules follow: discard the output, and run no tools from it. With the Python SDK, test for the value before any parsing or tool execution takes place.

```python
if response.stop_reason == "schema_enforcement_failed":
    ...  # discard the output; run no tools
```

This value differs from `tool_use`, the stop reason that asks the caller to execute a tool and continue.